**Same Python code, different machine, no region**

A script that calls Claude on Amazon Bedrock's `bedrock-runtime` endpoint may work on a laptop whose `~/.aws/config` names a region and then fail on a host that lacks the file. With no `AWS_REGION` or `AWS_DEFAULT_REGION`, and no region on the boto3 session or AWS profile, the Python SDK has nothing to resolve and raises `ValueError`. To avoid depending on that lookup, give the `AnthropicBedrock` client its `aws_region` argument.

```python
from anthropic import AnthropicBedrock

client = AnthropicBedrock(aws_region="us-west-2")
```